Temporary overload on the Claude API is a condition under which a failed call may be sent a second time. An application that summarizes support tickets, for example, can resubmit a ticket whose request failed this way instead of discarding it. You recognize the condition by HTTP status 529 in the response, together with the error type `overloaded_error`.